Fatima reviews tooling for her company's security team. A colleague's Claude Code plugin has one safety check, and she asks where else in a working session protection could be placed.

The made-up `enterprise-devops` plugin spreads its security automation over several hooks, the automated actions a plugin attaches to events. It is the advanced example in the plugin-structure skill, part of the plugin-dev plugin in Anthropic's claude-plugins-official repository. Its security features are listed as three: secret scanning before writes, permission validation on session start, and configuration auditing on completion.

In its `hooks/hooks.json`, `scan-secrets.sh` runs on `PreToolUse` with the matcher `"Write|Edit"`, `validate-permissions.sh` runs on `SessionStart`, and the `Stop` event runs `check-config.sh`. The example names this approach among its scaling considerations as "Layered security hooks and validation". Fatima can compare her colleague's plugin against those three moments: the start, each write, and the end.